**Briefing: when the ticket-triage skill moves an issue upward**

Anthropic's customer-support plugin, designed primarily for Cowork and also usable in Claude Code, includes a ticket-triage skill that assigns each support ticket a priority from P1 (Critical) to P4 (Low) and recommends a team to handle it. Three parts of its guidance send an issue up to a higher priority or to more attention.

**Security reports.** The initial-response template for a security concern has escalation built in. It thanks the customer for flagging the concern, says the matter is being reviewed immediately, and states: "I've escalated this to our security team for investigation." It also commits to following up with findings within a timeframe that is filled in for the ticket. A recommendation of a protective step for the customer to take in the meantime is conditional and is included only if action is needed.

**Doubtful priorities.** Where the right level is unclear, the skill's best practices favor the higher one. The reasoning concerns the SLA (service-level agreement), the response expectation attached to each level, which ranges from within 1 hour for P1 to within 2 business days for P4. Lowering a ticket's priority later is easier than recovering once an SLA has been missed.

**Recurring issues.** Low priority on individual tickets is no reason to leave a repeated problem unreported. When the same issue shows up again and again, the skill advises flagging it and escalating the pattern itself, even if each ticket taken alone ranks low.